The Zoom classic OAuth scope `phone:write:admin` covers account-wide phone number management. In the Zoom plugin for Claude (anthropics/knowledge-work-plugins), its associated APIs include "Create phone numbers", "Activate phone numbers", "Assign phone numbers", "Update a phone number" and "Delete a phone number". The list also has "Add BYOC phone numbers", the APIs that add, update and remove peering phone numbers, and "Assign a phone number to SMS campaign".